**Moving files between Claude and other apps**

A freelance grant writer drafts proposals with Claude and keeps her client documents in an online app. She is tired of downloading a finished draft from one window and uploading it in another, and she wonders whether the two can pass files directly.

Claude's changelog entry "Transfer files with connectors" answers this. It announced that file transfers are now generally available: a user can ask Claude to send their files to supported connected apps and to save files from those apps. A connector is the link between Claude and an app the user has connected.

For the grant writer, the step is to ask Claude to send the draft to the connected app, or to save a file that the app offers. The condition is that the app is supported, meaning its directory connector has file support added by its developer.